**OpenTelemetry events as the audit record for Code Mode**

OpenTelemetry events are what to audit from when people use Code Mode, the experimental Claude Code feature in which Claude writes JavaScript that makes tool calls. Spans alone can be incomplete: once code has made many calls, spans can be lost if Claude Code exits right away or the collector falls behind. Export events in addition to spans for that reason. Events can go missing as well, so run a collector that responds quickly and accepts large requests.